# Runbook: shutting down a Linked billing integration

Use this runbook when your product stops billing Claude API requests to customers' own organizations. That arrangement is Linked billing, part of the Claude Platform OAuth beta: customers link their organizations to your app, and you bill requests to them. You need the Admin role in your organization.

**1. Notify customers before you touch the app.** Anthropic sends them no email about a deletion, so your notice has to come first.

**2. Plan for what stops.** Deleting the app unlinks all of your customers. Any request that bills a customer is refused, all OAuth tokens are revoked, and the client ID no longer works. There is no undo.

**3. Clear pending edits.** In the Claude Console, open the app's **Settings** tab and either save or discard unsaved changes.

**4. Delete.** Under **Danger zone**, click **Delete app**, then confirm with **Delete app**. You can also choose **Delete** from the app's row menu on the OAuth apps page.

**If you return to Linked billing later,** you start from a new app. It gets a new client ID, each customer has to link it, and the monthly spend caps that customers set on the old app aren't transferred.

The replacement also begins in testing, where only the people on its **Test users** list can link. On the approval page, each of them must set a cap of $50 USD or less, and the amount field is prefilled with $50 USD. They aren't offered **Continue without a limit**, and the cap can't be removed in the Console until the app is live.